The flow of programmatic tool calling on the Claude API has five steps. Claude writes Python that calls your tool as a function, possibly several times and with preprocessing and post-processing logic. It runs that code in a sandboxed container. When a tool function is called, execution pauses and the API returns a `tool_use` block. You provide the result, and execution resumes. After all code execution completes, Claude gets the final output and carries on with the task. The code execution tool must be `code_execution_20260120` or later.